"Phased in behind a review" is the Claude Enterprise surface-access approach for cases where a constraint means a group must wait for a surface until a review clears. A surface is a place members use Claude, such as Claude Code, and the constraint is the second half of the organization's rollout objective. The grant phases in after the review clears, and the group gets the surface then. While the group waits, the constraint stays intact.